Triage in a shared webmail inbox means holding Shift to pick a run of messages, opening context menus, and resting the pointer on sender names to reveal their cards. A helpdesk developer wants to know which gestures can carry a held key.

In the browser use tool (`browser_toolset_20260801`) on the Claude API, five members accept an optional `modifiers` input: `left_click`, `right_click`, `middle_click`, `double_click`, and `triple_click`. The value is a chord held during the click, for example `"shift"` or `"ctrl+shift"`. Each of the five takes a `Target`, which is either a coordinate or a referenced element such as `ref_2`.

`hover` accepts the same `Target` shape but only moves the pointer. It doesn't click, and it has no `modifiers` input. All six members are on by default for supported models such as `claude-sonnet-5-5`, and the developer's own browser code performs them.